**Seeing what each project costs**

Per-project spending in Claude Desktop on third-party (3P) can be calculated from the data in your OpenTelemetry collector, provided devices run version 20.12914.0 or later. Chats and tasks that take place in a project are marked with that project's ID, and so are Code sessions that run in the project's folder on the user's computer. Take the metric `claude_code.cost.usage`, add up its values, and group the totals by the attribute that carries the ID, which is `claude.project.id`.